**Q: How do I see who's in a workspace, and add someone to it, with the Claude API?**

Use the workspace's `members` path, which takes two methods:

```
GET  /v1/organizations/workspaces/{workspace_id}/members
POST /v1/organizations/workspaces/{workspace_id}/members
```

List Workspace Members is the `GET` request, and it lists the members of the workspace identified by `{workspace_id}`. Create Workspace Member is the `POST` request to the same path, and it creates a member in that workspace. Both belong to the Claude API's Organization endpoints. Calls that act on one existing workspace member add `/{user_id}` to the end of this path.